A PDF, HTML or Markdown copy of an interactive page that Claude saved on the device, known as a live artifact, is available to users of Claude Desktop on third-party (3P) once the app is at version 20.3155.0 or newer. To get one, the user opens the **⋯** menu of the live artifact and chooses **Export**.